Only two query parameters belong in the browser redirect after your back end has pushed its authorization values to `auth.claude.com`: `client_id` and `request_uri`. In the Sign in with Claude beta, the sign-in click is answered with status 302, and the target is `https://auth.claude.com/oauth/authorize`. This Python line builds the target with `urllib.parse.urlencode`, given `AUTH = "https://auth.claude.com"` and a `par` dictionary saved from the pushed authorization request:

```python
redirect_to = f"{AUTH}/oauth/authorize?{urlencode({'client_id': CLIENT_ID, 'request_uri': par['request_uri']})}"
```